Order matters when your own code walks the key set of the beta Access Transparency transparency log: read `algorithm` first, drop any key with an unsupported value, and only then parse `verifier_key`, the key's C2SP note-verifier string. The same code must tolerate several signature lines on one checkpoint, the signed statement covering the log's entries. An ML-DSA-65 key starts signing beside the ECDSA key on February 5, 2027, so both behaviors must be in a custom verifier ahead of that day.